Sometimes the number of units already on their way from a vendor is unknown at the moment a reorder is sized. In that case the recommended quantity should come with a plain statement that it assumes nothing is inbound. Whenever inbound units are known, they are always deducted from the target along with stock on hand. Both instructions are given to Claude by the inventory-planner skill, which ships in Anthropic's small-business plugin in the anthropics/knowledge-work-plugins repository.